Declining a task and being unable to do it are different behaviors, though both may score 0 in an eval of a Claude application. A combined total hides how many cases fell into each group. The harness therefore tracks declined cases on their own and keeps them among graded outcomes, not among errors such as timeouts. The separate count of declined cases is the refusal metric.